Thinking parameters in a Claude API request interact with prompt caching in two tiers. Any change to them invalidates the messages cache, on every model. On models that render the thinking configuration ahead of the tools and system prompt, the change also invalidates the tool and system caches. How much cached content is lost therefore depends on where the model places that configuration.